`review-agent-answers` is one of the skills in the AI Agents for GoHighLevel plugin from MakeBox, listed in the Claude plugin marketplace. It checks how a GoHighLevel AI agent really answers customers, and it finds wrong, invented or unhelpful answers along with their cause. The skill can also test an agent with sample questions before launch.